**Our Case bucket is on Google Cloud Storage. What path and filename do I use to report our findings on a Safety Case?**

Write to `<organization ID>/review-responses/<case_id>.json`. On Amazon S3 the path is `review-responses/<case_id>.json`, with no organization folder.

This is the response file in Enterprise Frontier Safeguards (beta). It tells Anthropic that your team investigated the Safety Case and what it found, and it's the way to respond without the Safety Cases API. Name it with the Safety Case's `id`, which starts with `rvc_`, and put that same ID in the file's `case_id` field. For example, `rvc_01Hq3Zt8KpWv5NcR2yLbXs7D.json` must contain `"case_id": "rvc_01Hq3Zt8KpWv5NcR2yLbXs7D"`.